**Q: I just reloaded VS Code, typed a question to Claude Code without touching my editor, and the path of my open file went along with the message. Is that supposed to happen? Can I stop it?**

Yes, it is intended, and yes, you can turn it off. Claude Code 2.1.334 changed the VS Code extension so that the open file's path goes with your next message right after VS Code starts or reloads. Before that release, the path was attached only after you clicked in the file. The setting that turns this behavior off is:

```
claudeCode.attachOpenFile
```

Use that setting if you would prefer that the open file's path not accompany your message.